A sales operations manager wishes her staff could hand off a task in their usual chat app and receive a finished deck or spreadsheet back. She wants to know whether any company has set this up, and how long it took. Rakuten did so with Claude Managed Agents, according to Anthropic's customer case study. When Anthropic released Claude Managed Agents, Rakuten shipped enterprise agents across product, sales, marketing and finance. The agents plug into Slack and Teams, where employees assign them tasks and get back deliverables such as spreadsheets, slides and apps. Each specialist agent, one focused on a given area of work, was deployed within a week.